**Can I stop Claude Code reading outside my project even when I run in `bypassPermissions`?**

For Claude's file tools, yes. Set `permissions.blockReadsOutsideWorkingDirectories` to `true`, which needs Claude Code v2.1.257 or later. The block holds in every permission mode, `bypassPermissions` included. Calls to `Read`, `Grep`, `Glob` and `LSP` that target paths outside your working directories are denied, and Claude is told to ask you to add the directory with `/add-dir`.

```json
{
  "permissions": {
    "blockReadsOutsideWorkingDirectories": true
  }
}
```

Shell commands are handled differently: Claude Code doesn't refuse them in the same manner, so this setting alone is not an outright ban on shell access to those paths.